A training coordinator at a logistics firm hands her developer a wish list for Zoom workshops: record who attended, kick off follow-up tasks after each session, and fetch the recordings automatically. The developer wonders whether these need three separate approaches.

One pattern covers all three. In "Retrieve Meeting Details and Subscribe to Events", a guide within the partner-built Zoom plugin for Claude (anthropics/knowledge-work-plugins), the REST API + webhooks pattern delivers server-side HTTP events, which Zoom sends to the developer's endpoint. The guide recommends it for backend processing of meeting lifecycle events, attendance tracking, post-meeting workflows, recording download automation and standard event-driven architectures. The coordinator's three items appear on that list directly. The plugin skills needed are `zoom-rest-api` → `webhooks`. Since Zoom sends webhook events for all meetings in the account, the developer filters them by meeting ID to keep only the workshops.